**Approval prompts when `allowedEgressHosts` opens `*` to web fetch**

`allowedEgressHosts` in Claude Desktop on 3P (third-party deployments) can open every public page to web fetch in tasks and chats:

```json
{"host": "*", "tools": ["WebFetch"]}
```

Claude then asks before opening a page that the user did not name, no search found, and no page of the same site linked to. In **Auto**, a safety check judges the page instead. In **Skip all approvals**, nobody is asked. Pages of a host that another entry names open without a question.